Priya is building a travel-desk assistant on the Claude API. When a guest asks about both the forecast and the local time at a destination, she wants both lookups requested at once, and she spends an afternoon hunting for a switch that would allow it.

No such switch needs turning on. The feature is parallel tool use, meaning that Claude can call several tools in a single assistant turn, and the Claude API has it on by default. It stays on unless a developer sets `disable_parallel_tool_use`. Priya only has to pass her tools with the request and avoid that setting. In the Claude Cookbook's recorded run with `claude-sonnet-5-5`, a weather-and-time question produced two tool calls in one turn with nothing special configured. Being allowed to call tools in parallel is not a guarantee, though: on some prompts a model may still call them one at a time.